When a company is opening a business bank account, or is facing a periodic review by its bank, its document pack can be checked against the list that the bank itself uses. Every item on that list is taken in turn, and issue and expiry dates are examined too. In the Orla Finance Ai Recipes plugin, listed on the Claude marketplace, this job falls to the skill named orla-recipe-account-opening-pack.